"Download 2.1.0 for review," reads the ticket at an aquarium, so the developer puts `2.1.0` into the URL for the animal-care plugin and receives `400`.

A version in the Plugins API for Claude Enterprise organizations has two identifiers. `manifest_version` is a version string such as `"1.5.0"`. `id` starts with `pluginver_`, as in `pluginver_01Jd5sK2nQ8wE4rT6yU1iO3p`, and it is the value that paths and `served_version_id` use. A `{version}` path value is handled this way:

- Without the `pluginver_` prefix, it returns `400`. The exception is the literal `latest` on an endpoint that allows it.
- With the prefix but not identifying a version of that plugin, it returns `404`.

`GET /v1/organizations/plugins/{plugin_id}/versions/{version}` allows `latest`, while the `/content` download path does not. To fill the ticket, the developer lists the plugin's versions, finds the item whose `manifest_version` is `"2.1.0"`, and uses its `id` in the download path.